Checking the same numbers each morning is a routine that can be turned into a scheduled Slack post. One message is enough to arrange it: `@Claude every morning at 8, post yesterday's key metrics as a chart with a two-line summary of anything unusual.` The mention goes to Claude Tag, which treats it as a recurring metrics report. Where the figures come from a data warehouse, the channel needs that warehouse connected.